**Dangerous `rm` commands in Claude Code's `bypassPermissions` mode**

A safety prompt guards destructive deletes in Claude Code's `bypassPermissions` mode. On v2.1.311 or later, that prompt can be removed so that dangerous `rm` commands run without asking, at the cost of losing the safeguard. The control is `CLAUDE_CODE_EVEN_MORE_DANGEROUSLY_SKIP_PERMISSIONS`, set to `1`, and in some cases the prompt remains even then. Adding the variable under `env` in `settings.json` does nothing; it has to be present in the environment from which Claude Code is launched, as in this PowerShell line:

```powershell
$env:CLAUDE_CODE_EVEN_MORE_DANGEROUSLY_SKIP_PERMISSIONS = "1"
```